Rolling back a change that did not work out, joining several packages of expertise for one complicated job, and keeping that expertise within the organization that wrote it are all possible when teaching Claude an organization's own methods. The first ability is version control, which also tracks changes over time. The second is known as composability, and the third is privacy to the creating organization. The feature offering all three is Claude's custom skills.